# Shopping Agent and Merchant Agent Compared: Anthropic's Commerce Blueprint

Anthropic's blueprint for commerce agents on Claude contains two agents with different users. The shopping agent talks to customers, and the merchant agent supports the people who run the store. They differ in what the repository ships for each and in the safeguards Anthropic describes.

| | Shopping agent | Merchant agent |
|---|---|---|
| Packaged as | Skills and tools | Skills |
| Capability areas | Catalog search, multi-item planning, deep research, personalization, customer care | Sales analytics, catalog and inventory management, marketing and promotions |
| Interface component | In-conversation UI | In-portal UI, such as charts and dashboards |
| Safeguard described | Guardrails designed to constrain prices and products to actual catalog data; avoids manipulative upsell patterns | A person approves a proactively suggested change before anything goes live |

**Interfaces.** Each agent has a user interface component in the repository. For shoppers it appears within the conversation. For merchants it appears in a portal, with charts and dashboards given as examples.

**Safeguards.** The two protections apply to different things. On the shopping side, the guardrails concern what the agent tells a customer: they are meant to hold both products and prices to what the catalog really contains, and the agent steers clear of manipulative upselling. On the merchant side, the control concerns changes to the store. A change that the merchant agent proposes on its own initiative waits for human approval, which, as Anthropic puts it, means "users get the final say while their agent watches the store."